**Q: Can Subframe do a proper design system? Which component libraries?**

Yes. Subframe, the UI design plugin in the Claude marketplace, lets you build a design system from two kinds of parts. The first is code-ready headless components, for which its listing names Radix, shadcn and Base UI. The second is design tokens, which are kept in a theme. Together, the components and the tokens make up the design system, and Subframe uses those same components and tokens when new screens are designed.